**Q: Just checking: the last step of the initiating-coverage skill gives me a Word document, and everything else has to be done first?**

A: That's right. Task 5, Report Assembly, is the final task of the initiating-coverage skill in Anthropic's anthropics/financial-services repository. It compiles the final equity research initiation report, 30-50 pages long, and delivers it as a .docx file with nothing else attached. It requires all previous tasks (1-4): company research, financial modeling, valuation analysis and chart generation. The skill tells Claude to verify that those inputs exist before executing Task 5, and because the skill runs one task per request, you ask for Task 5 separately.